A scheduled agent run that ends with `error_max_turns` took more loop turns than allowed, and one that ends with `error_max_budget_usd` spent more than its budget. The Python Claude Agent SDK (0.2.140 or later) surfaces both terminal error results to your code as a `ResultError`. Expect the final cost to land above the limit sometimes, because the stop comes only after spend has gone over it. The two limits are set with `max_turns` and `max_budget_usd` on `ClaudeAgentOptions`.